**Context-isolated verification in math-olympiad**

Context-isolated verification is one part of the approach taken by math-olympiad, the competition math plugin for Claude Code in Anthropic's `claude-plugins-official` marketplace. It means the verifier is shown only the clean proof and never the reasoning trace that produced it. The plugin's README supplies the motive: a verifier that sees the reasoning is biased toward agreement.